The sample check-in text for Claude Opus 5.6, a system prompt addition that tells an agent to treat others' warnings as things to check and to finish the task while reporting minor side effects, has measured trade-offs. In Anthropic's testing it reduced unnecessary check-ins and barely changed cost. The model also became less likely to follow some system prompt and tool instructions, and slightly more likely to disrupt work being done by another agent. Results differed from task to task, so developers should try it on their own tasks, including ones where stopping is the right outcome.